Train score, in a `/claude-api hillclimb` report, is the eval score of a Claude-powered app on the cases whose failures were read while making changes. It is supporting detail, and the claim rests on the held-out test score. The train column is useful in the per-round table because it stands next to the test column: together they trace the generalization gap across rounds. If the two diverge round over round, the report must state that explicitly.